**Video subscribe fails in my Zoom Video SDK Windows app. Where should the subscribe call go?**

Put it in the `onUserVideoStatusChanged` callback. That is the fix given by the `video-sdk/windows` skill in the partner-built Zoom plugin, found in Anthropic's knowledge-work-plugins repository, under its troubleshooting entry for failed video subscriptions. The entry points to the skill's Video Rendering guide, `examples/video-rendering.md`, which covers displaying video with the Canvas API.

If `onUserVideoStatusChanged` never fires at all, the skill handles that as a separate problem: callbacks not firing is covered by its Windows Message Loop guide, because the SDK's callbacks need a Windows message pump in order to work.